**Q: What does the litigation-legal `/chronology` skill actually count as an event, and how many does a document produce?**

Step 3 of Anthropic's `/chronology` skill, "Extract events," looks for five kinds of dated event:

- Email: `[date] [sender] told [recipient] [subject/content]`
- Meeting: `[date] [attendees] met about [topic]`, per a calendar entry or notes
- Decision: `[date] [decision-maker] decided [what]`, per a memorializing document
- Filing or pleading: `[date] [party] filed [motion/complaint/response]`
- External event: `[date] [thing happened]`, such as a contract signed, a product launched or a regulator acting

A document usually yields one event. Occasionally it yields zero, when it is undated or establishes no event. Sometimes it yields several, as with a meeting summary that covers multiple decisions.